# The HubSpot connector in Claude Tag

An admin adds the HubSpot connector to Claude Tag so that Claude can read pipeline, deal, and contact data from HubSpot. The access belongs to channels. In any channel where the connector is on, Claude can pull the state of a pipeline, a deal, or a contact when someone mentions `@Claude` and asks.

**Whose access Claude uses.** Claude signs in to HubSpot with a credential of its own. It does not borrow the credential of the person who asks the question, or of any other person. That credential is the token of a HubSpot private app created for this purpose.

**What kind of integration it is.** The connector makes calls to HubSpot's HTTP API. Two other kinds of integration are easy to confuse with it, and it is neither of them. It is not an MCP server, and it is not the personal connector that a member sets up on claude.ai.

**Where the credential is applied.** A component called the Agent Proxy adds the credential to the request at the network boundary. That boundary lies outside the sandbox, so the injection of the HubSpot token happens outside the sandbox as well.

A sales team shows how these parts fit together. A member writes to `@Claude` in a channel that has the connector on and asks about the state of a deal. Claude calls HubSpot's HTTP API, the Agent Proxy supplies Claude's own credential at the network boundary, and Claude reports the deal state in the channel.